**Q: My understanding is that when an account drops a competitor's product, Common Room's signals guide says to jump on it. Correct?**

Correct. In the signals guide for the Common Room plugin's account-research skill, a competitive product being removed from an account's stack is described as a "window of opportunity" and rated "very high priority". It sits among the intent signals, the 3rd-party category, alongside two related entries with milder readings. A general tech stack change means the account may need new integrations. A spike in website activity indicates that the account is in an active research phase. The guide lists competitor removal as its own row, separate from ordinary stack changes, and attaches the very high priority rating to that row.